**Where an `sk-ant-oat01-` token comes from**

An `access_token` that begins with `sk-ant-oat01-`, returned beside an `expires_in` count of seconds, is the result of a successful Workload Identity Federation exchange with the Claude API. To get it, a workload POSTs the JSON body below with `content-type: application/json`, placing its identity JWT in `assertion`. The rule ID begins with `fdrl_`, the service account ID with `svac_`, the workspace ID with `wrkspc_`, and the organization ID is a UUID. The endpoint is `https://api.anthropic.com/v1/oauth/token`.

```json
{
  "grant_type": "urn:ietf:params:oauth:grant-type:jwt-bearer",
  "assertion": "<the JWT>",
  "federation_rule_id": "fdrl_...",
  "organization_id": "00000000-0000-0000-0000-000000000000",
  "service_account_id": "svac_...",
  "workspace_id": "wrkspc_..."
}
```